`tool_choice={"type": "tool", "name": "get_weather"}` forced a tool call on models such as Claude Sonnet 5, and Claude Sonnet 5.6 rejects it. The Python SDK replacement uses `auto`, strict tools and an instruction in the prompt:

```python
client.messages.create(
    model="claude-sonnet-5-6",
    max_tokens=1024,
    tools=[{**tool, "strict": True} for tool in tools],
    tool_choice={"type": "auto"},
    messages=[
        {
            "role": "user",
            "content": "What's the weather in Paris? Use the get_weather tool.",
        }
    ],
)
```

A real request should also set an effort level and leave room for thinking. Otherwise the response can stop before it reaches the tool call.